**Starting a side project and an old tutorial uses Claude Opus 5. Is that still the newest Opus, or am I behind?**

You're behind: the current Opus model is Claude Opus 5.6. Claude Opus 5, which came out on July 24, 2026, now carries the lifecycle status Active (legacy). It remains available, so the tutorial's Claude API model ID, `claude-opus-5`, still refers to a model you can call. Anthropic's recommendation is that developers using Claude Opus 5 consider migrating to Claude Opus 5.6, and it publishes a migration guide that covers what changes between the two. You can follow the tutorial as written on the legacy model, but look at Claude Opus 5.6 before you commit the project to it.